Two parameters of the same MCP tool cannot be given header names that are identical or that differ only in letter case, so `TenantId` and `tenantid` would clash if both appeared in one `inputSchema`. The constraint applies to the values of `x-mcp-header`, the schema property that picks the name for a parameter's `Mcp-Param-{name}` HTTP header. SEP-2243, the Model Context Protocol proposal for Streamable HTTP headers created 2026-02-04 with Final status, states it as a MUST; subsequent changes to the protocol are recorded in the current specification instead.